**A new colleague can sign in to Claude for Government and see his account, but he can't send anything to Claude. Is his role wrong?**

Check his seat tier first. Each Claude for Government user has two separate attributes. The role decides what the person can manage. The seat tier decides which models the person can use and how much. A user with no seat tier can sign in and see their account but can't send messages to Claude, which matches what your colleague is seeing. His role governs what he can administer, so model access is a question for the seat tier. Seat assignments belong to each organization, the group of users that he shares seats and policies with.